# Reference card: calls for working on an existing PDF

Anthropic's `pdf` skill, part of the anthropics/skills repository, uses two Python libraries to read or rework a PDF that already exists. The calls below are grouped by the object on which they are made.

**On a pypdf reader.** After `reader = PdfReader("document.pdf")`, the attribute `reader.metadata` describes the file through four fields:

```python
meta = reader.metadata
print(f"Title: {meta.title}")
print(f"Author: {meta.author}")
print(f"Subject: {meta.subject}")
print(f"Creator: {meta.creator}")
```

**On a pypdf page.** `page.rotate(90)` makes a clockwise turn of 90 degrees. To keep the result, the skill hands the turned page to a `PdfWriter` with `add_page` and writes a new file, `rotated.pdf` in its example.

**On a pypdf writer.** Breaking a document into single pages takes one new writer per page. The index from `enumerate` supplies each file's name:

```python
for i, page in enumerate(reader.pages):
    writer = PdfWriter()
    writer.add_page(page)
    with open(f"page_{i+1}.pdf", "wb") as output:
        writer.write(output)
```

**On a pdfplumber page.** The file is opened with `pdfplumber.open` in a `with` statement, and its pages are found in `pdf.pages`. The skill presents `page.extract_text()` as the way to extract text with layout. Tables come from `page.extract_tables()`, and each returned table can be walked row by row:

```python
import pdfplumber

with pdfplumber.open("document.pdf") as pdf:
    for i, page in enumerate(pdf.pages):
        print(page.extract_text())
        tables = page.extract_tables()
        for j, table in enumerate(tables):
            print(f"Table {j+1} on page {i+1}:")
            for row in table:
                print(row)
```